**Working with merge requests and issues from Slack**

A team that wants Claude to comment on merge requests, manage issues and read projects from Slack needs Claude Tag's GitLab connection. An admin sets it up with an access token, and Claude performs those actions over the GitLab API. Teams should not confuse it with repository cloning, since that capability comes from Claude Tag's GitHub connection.